**Finding out what a tool returned**

Hana works on observability at a software company and reads the traces that Claude Code sessions export. A developer reported an odd answer, and she wants to see what the web search and a connected MCP server's tool actually returned during that session.

Claude Code 2.1.283 extended the OpenTelemetry span event named `tool.output`. It now includes the outputs of MCP tools, WebFetch and WebSearch.

This applies only when tool content logging is switched on with an environment variable:

```bash
OTEL_LOG_TOOL_CONTENT=1
```

With the variable set for future sessions on 2.1.283 or later, Hana can open the `tool.output` event in a trace and read what an MCP tool, a WebFetch call or a WebSearch call gave back.